Deji is building a checkout form for a bicycle parts retailer and needs to know which details a courier requires before it accepts a parcel. Written documentation helps, but he would prefer to check against current data.

The Voila API plugin, found in the Claude plugin marketplace, comes with more than reference text. It bundles scripts for both Node.js and Python, and its listing says these let users query live courier data and field requirements directly. That answers Deji's problem in two ways: the courier data he gets is live, and the field requirements tell him what his form has to collect. He installs the plugin and uses the bundled scripts to look up the couriers and fields he cares about. The plugin's endpoint documentation on couriers, one of its nine categories, sits alongside the scripts.